# The agent as the home of configuration

Claude Managed Agents separates the definition of an agent from the sessions that use it. Under the `managed-agents-2026-04-01` beta, the model, the system prompt and the tools are given when the agent is created. They are the fields `model`, `system` and `tools`, and they appear at the top level of the `POST /v1/agents` body:

```json
{
  "name": "Code Reviewer",
  "model": "claude-opus-5-6",
  "system": "You are a senior code reviewer. Be thorough and constructive."
}
```

A `tools` array would stand beside these three keys.

A session points at such a definition, so the definition has to exist first. Creating the agent is the required first step, and a request to `POST /v1/sessions` can only follow it.

The pointer is the session's `agent` field, which can be written briefly or in full. The brief spelling is the bare ID string:

```json
{ "agent": "agent_abc123" }
```

The full spelling is an object with `type` set to `"agent"`, the `id`, and a numeric `version`:

```json
{ "agent": { "type": "agent", "id": "agent_abc123", "version": 1 } }
```

Both fragments show only the `agent` field of the session body.

Sometimes one session needs a setting that differs from the agent's. A developer may want to try a shorter system prompt once, for example. The `agent_with_overrides` form of the same `agent` field serves this case: it can override `model`, `system` or `tools`, and its reach ends with the session that sent it. Overrides do not remove the ordering rule, since there must be an existing agent whose settings are being overridden.